For a single sampling iteration within a Claude beta Messages API request, usage data includes the input and output token counts (`input_tokens`, `output_tokens`), the `model` as a `Model` or null, and cache figures. Those cache figures are `cache_creation` plus two counts that fall back to 0:

```
cache_creation_input_tokens: number   default: 0, minimum: 0
cache_read_input_tokens: number       default: 0, minimum: 0
```

An entry in `usage.iterations` with this shape is marked `type: "message"`, and its schema name is `BetaMessageIterationUsage`.